CLAUDE.md files, together with references to org-wide skills, are where Anthropic encodes its secure coding guidelines, so that code follows them the minute it is generated. Deputy CISO Jason Clinton wrote on July 21, 2026 that such guidelines were previously difficult to enforce and rarely standardized. The arrangement is a closed loop: once an agent discovers a bug class, the relevant file is updated to keep it from recurring in future code. Clinton cautions that this does not mean all code comes out perfect.